A platform engineer named Hana maintains a Claude Code extension for forty developers. Its error-recovery code needs about three seconds. It completes for colleagues who updated recently and runs out of time for those who have not.

The extension is a mod, a plugin with hooks that react to events, and the recovery code sits in a `.catch` handler. That handler has its own execution time limit, which depends on the version:

- Claude Code v2.1.339 or later allows 15 seconds.
- Earlier versions allow 1 second.

Three seconds fits the newer limit and exceeds the older one. Hana can move the whole team to v2.1.339 or later. If she has to support earlier versions too, she should trim the `.catch` handler so that it finishes within 1 second.